**updatedInput**

`updatedInput` is a field inside `hookSpecificOutput` that lets a Claude Code PreToolUse hook rewrite a tool call instead of blocking it. PreToolUse fires before the call. With `permissionDecision` set to `ask`, the user sees the rewritten call and approves it. With `allow`, the rewritten call runs without a prompt.

```json
{
  "hookSpecificOutput": {
    "hookEventName": "PreToolUse",
    "permissionDecision": "ask",
    "updatedInput": {
      "command": "..."
    }
  }
}
```

`updatedInput` replaces the whole input object, so the hook must echo back any fields it isn't changing or they are lost.